**Subagents in a Claude Code dynamic workflow**

A subagent in a Claude Code dynamic workflow is a full Claude Code agent, spawned by the JavaScript orchestration script that Claude writes for a task. It begins with a clean context, and the only thing it sees is the prompt that the script gives it. For its work it uses the working directory of the session that launched the workflow, and its tools are those on the allowlist the user configured. Dynamic workflows require Claude Code CLI v2.1.154 or later.